**Q: Claude for Excel on Bedrock: is a proxy required? What AWS setup?**

No proxy is needed. On the Bedrock direct connection path, Claude's Office add-in authenticates via Microsoft Entra ID and calls Amazon Bedrock itself, with no intermediaries.

On the AWS side you need:

- An AWS account with Claude model access enabled in the region you are targeting.
- An IAM OIDC identity provider and an IAM role, configured to trust Microsoft Entra ID tokens.

These come in addition to the requirements common to all third-party paths, such as Microsoft 365 with Entra ID. Check your region before you start, because Bedrock direct does not support AWS GovCloud (US) regions.